**Q: My PDFs are hosted online, not on disk. How do I turn a link into something I can drop into a Claude batch request in Python?**

Download the bytes, base64-encode them, and decode the result to a string:

```python
import base64
import httpx2

pdf_url = "https://assets.anthropic.com/m/1cd9d098ac3e6467/original/Claude-3-Model-Card-October-Addendum.pdf"
pdf_data = base64.standard_b64encode(
    httpx2.get(pdf_url, follow_redirects=True).content
).decode("utf-8")

document_block = {
    "type": "document",
    "source": {
        "type": "base64",
        "media_type": "application/pdf",
        "data": pdf_data,
    },
}
```

Here `httpx2.get` fetches the file with `follow_redirects=True`, `base64.standard_b64encode` encodes the response's `content`, and `.decode("utf-8")` produces the string. That string goes in the `data` field of the document's `source`. Place the block in the user message's `content` list within an entry of your Message Batches API call, and remember that the batch runs asynchronously.